**What actually changed in Claude Security in October 2026? I keep hearing there's a new version.**

On October 21, 2026, Anthropic announced a new version of Claude Security, its product for finding vulnerabilities in code. The update has four main parts. Claude Security now monitors repositories continuously as code changes instead of waiting for someone to start a scan. It tracks each finding until the issue is fixed. It learns from context that a team adds about its environment. It also connects to a team's other tools through an API and through MCP, where it is offered as a connector in Claude.ai and Claude Code. The new version became available that same day in public beta for Claude Enterprise customers.